`CLAUDE_CODE_AUTO_MODE_MODEL` is an environment variable that arrived in Claude Code 2.1.302, a release of Anthropic's agentic coding tool. It chooses the model used by the client-side classifier in auto mode, the permission mode in which a classifier checks tool calls. The variable does not change the model for server-side auto mode. Server-side auto mode received a separate improvement in the same release: when a conversation is too long for the safety check, it is now compacted, where previously every checked tool call was denied.